**Q: The PHP methods take camelCase arguments like `maxTokens`, so presumably raw extra fields should be camelCase too?**

No. When you send extra or undocumented values through the Anthropic PHP SDK, write each key the way the Claude API spells it, so `max_tokens` and not `maxTokens`. The camelCase form belongs to the method's named arguments.

Three options on `Anthropic\RequestOptions` carry the extras, and they work with any endpoint: `extraQueryParams` for the query string, `extraBodyParams` for the request body, and `extraHeaders` for headers.

```php
use Anthropic\RequestOptions;

$message = $client->messages->create(
    maxTokens: 1024,
    messages: [['role' => 'user', 'content' => 'Hello, Claude']],
    model: 'claude-opus-5-6',
    requestOptions: RequestOptions::with(
        extraQueryParams: ['my_query_parameter' => 'value'],
        extraBodyParams: ['my_body_parameter' => 'value'],
        extraHeaders: ['my-header' => 'value'],
    ),
);
```